A computer science student's console program calls Zoom to sign in and then sits silent, and she cannot tell whether it is working or stuck. The Zoom plugin for Claude (anthropics/knowledge-work-plugins) has a Windows Meeting SDK authentication guide whose `WaitForAuthenticationWithProgress(int timeoutSeconds = 30)` example addresses this. It loops until `g_authenticated` or `g_exit` is set. Each pass processes Windows messages, since a missing message loop is the most common reason the authentication callback never arrives, and then sleeps 100 ms. Every 5 seconds it prints "Still waiting...", and it returns false when the timeout, 30 seconds by default, is reached.

```cpp
bool WaitForAuthenticationWithProgress(int timeoutSeconds = 30) {
    auto startTime = std::chrono::steady_clock::now();
    int lastProgressSeconds = 0;
    while (!g_authenticated && !g_exit) {
        MSG msg;
        while (PeekMessage(&msg, NULL, 0, 0, PM_REMOVE)) {
            TranslateMessage(&msg);
            DispatchMessage(&msg);
        }
        auto elapsed = std::chrono::duration_cast<std::chrono::seconds>(
            std::chrono::steady_clock::now() - startTime).count();
        if (elapsed > lastProgressSeconds && elapsed % 5 == 0) {
            std::cout << "Still waiting... (" << elapsed << "s)" << std::endl;
            lastProgressSeconds = elapsed;
        }
        if (elapsed >= timeoutSeconds) {
            return false;
        }
        std::this_thread::sleep_for(std::chrono::milliseconds(100));
    }
    return g_authenticated;
}
```